A veteran teacher with little patience for software talk is trying Claude for Teachers for the first time. He wants to know what he will be told once his lesson materials are finished and how he gets them onto paper.

Anthropic's k12-lesson-plan-creation skill (repository anthropics/k12-teacher-skills) spells out the handover message in its guide claude-artifact.md, which applies when the lesson is made as Claude Docs and printable Design pages. Claude is to say in plain words what it made and where, with the links. It tells the teacher they can print after exporting to PDF. It then asks for any changes the teacher wants to make. The guide also instructs Claude, "Don't talk about tools or formats," so the message stays on the materials, their links, printing and revisions.